An upgrade from Claude Opus 5.5 to Claude Opus 5.6 touches five areas of prompting. The detail and length of written work differ between the two models, as do progress updates, safeguard refusals, effort, and research and long agent tasks. Anthropic explains what to change in a prompt for these differences in the guide named "Prompting Claude Opus 5.6".